The license terms that a contributor grants when submitting work to the claude-code-playground project are written in a contributor agreement at version 2.2. Its counterparty is Anthropic, PBC, which owns and manages the project and appears in the text as the "Company". The document is titled Individual Contributor License Agreement ("Agreement") v2.2, and it is stored as CLA.md in the anthropics/claude-code-playground repository on GitHub.